# What to send when Claude Desktop won't install or configure

Installation and configuration problems with Claude Desktop on a third-party provider (Claude Desktop on 3P) go to your Anthropic account team, along with a file produced beforehand. That file leaves out conversations, but its logs may contain quoted text from messages, files, or tool output, which is why an admin should read through the contents before sharing. The file in question is the diagnostic report.